**For a Zoom meeting that repeats at a set time, I keep the scheduled type, 2, and just add a repeat rule. Correct?**

The type has to change. In the meeting lifecycle example of the Zoom plugin (`partner-built/zoom-plugin` in Anthropic's knowledge-work-plugins repository), `type: 2` is a scheduled meeting, while a recurring meeting with a fixed time uses `type: 8`. That meeting object also carries a `start_time`, a `duration` and a `recurrence` object, which defines the repeat schedule:

```javascript
const recurringMeeting = {
  topic: 'Weekly Team Sync',
  type: 8,  // Recurring with fixed time
  start_time: '2025-03-15T10:00:00Z',
  duration: 30,
  recurrence: {
    type: 2,  // Weekly
    repeat_interval: 1,
    weekly_days: '1,3,5',
    end_times: 20  // 20 occurrences
  }
};
```

The `type: 2` inside `recurrence` is a separate field that means weekly. The example sends the object as the JSON body of a `POST` to `https://api.zoom.us/v2/users/me/meetings`.